An engineering manager at a logistics startup wants code reviews to follow a fixed order every time: machine checks first, deeper judgment next, then a written report. She asks how a Claude Code plugin command could lay that out.

The `complete-review.md` example in the plugin-dev plugin's command-development skill (anthropics/claude-plugins-official) runs in five phases:

1. Automated analysis runs the plugin's analyzer through inline bash.
2. Deep review launches the code-quality-reviewer agent.
3. The standards check uses the coding-standards skill.
4. Report generation compiles the findings following a template.
5. Recommendations produce prioritized action items.

The first and fourth phases reach plugin files through `${CLAUDE_PLUGIN_ROOT}`, the variable that gives a portable path to the plugin:

```markdown
Run plugin analyzer: !`node ${CLAUDE_PLUGIN_ROOT}/scripts/analyze.js $1`

Template: @${CLAUDE_PLUGIN_ROOT}/templates/review-report.md
```

Here `$1` is the file path passed to the command.